The Enrichley plugin for Claude pairs a prepare tool with a run tool for three of its features: Company Lookalike, which finds similar companies; People Search, which finds decision-makers; and Email Finder, which finds and verifies work emails. The three matching pairs are named as follows:

```
enrichley_prepare_company_lookalike_run
enrichley_run_company_lookalike

enrichley_prepare_people_search_run
enrichley_run_people_search

enrichley_prepare_email_finder_run
enrichley_run_email_finder
```